**Worked example: separate Bedrock bills for two teams**

A company runs Claude Code through Claude apps gateway with Amazon Bedrock as the upstream. Its platform and data teams both use `claude-opus-4-8`, and finance wants AWS billing to show each team's share.

In AWS, the administrator creates one Bedrock application inference profile per team and model, which makes two here. Each gets a tag naming its team, and the tag is activated as a cost allocation tag. The role that signs the upstream's Bedrock requests is allowed to invoke `application-inference-profile/*` ARNs; that is the gateway's principal, or the assumed role when `assume_role` is set.

In `gateway.yaml`, each team receives its own model id, and each identity provider (IdP) group is pinned to its team's id:

```yaml
models:
  - id: platform-claude-opus-4-8
    upstream_model:
      bedrock: arn:aws:bedrock:us-east-1:123456789012:application-inference-profile/abc123
  - id: data-claude-opus-4-8
    upstream_model:
      bedrock: arn:aws:bedrock:us-east-1:123456789012:application-inference-profile/def456
managed:
  policies:
    - match: {groups: [team-platform]}
      cli: {availableModels: [platform-claude-opus-4-8], enforceAvailableModels: true}
    - match: {groups: [team-data]}
      cli: {availableModels: [data-claude-opus-4-8], enforceAvailableModels: true}
    - match: {}
      cli: {availableModels: [claude-opus-4-8, claude-sonnet-4-6], enforceAvailableModels: true}
```

Both ids contain `claude-opus-4-8`, the id of the model actually served, which lets the gateway's spend meter price them. The gateway checks `availableModels` on every request. The last entry, `match: {}`, covers developers in neither group; if it were missing, they would get the full model catalog and could charge either team's profile.

One instruction goes out to developers. Members of `team-platform` start Claude Code with `--model platform-claude-opus-4-8`, and members of `team-data` use `--model data-claude-opus-4-8`. Omitting the flag starts the session on the default model, and the gateway refuses that model for pinned teams. AWS billing then groups the spend by the activated team tag.